A developer at an appliance manufacturer, Ingrid, has thousands of pages of repair manuals. Her workaround is copying whichever chapter seems relevant into each prompt, which will not hold up once technicians use the tool daily. She needs retrieval augmented generation (RAG), and the "Retrieval Augmented Generation" section of the Claude Academy course "Claude on Google Cloud" is an implementation guide for production RAG systems. It covers text chunking, embeddings, hybrid search with BM25, multi-index architectures, reranking and contextual retrieval. Working through those topics teaches Ingrid to develop a RAG pipeline that could replace her manual copying. The course uses Anthropic models through Google Cloud's Agent Platform and expects Python proficiency.